# Agents and agent scopes in @Claude

The claude-tag-troubleshoot plugin, published in Anthropic's GitHub repository anthropics/claude-tag-plugins, includes a skill called `config-guide` that describes how @Claude is configured. @Claude is the agent that responds when someone tags `@Claude` in a connected chat surface. Its configuration model rests on two ideas, the agent and the agent scope.

An **agent** is the unit of identity for @Claude. It owns sessions, and it carries configuration: the model, skills, plugins, default GitHub repos, default environment and custom instructions. Each organization has exactly one **org-level agent**. A bare `@Claude` mention resolves to this agent when no narrower agent scope matches.

An **agent scope** is an agent overlay bound to a specific Slack surface, and it comes in two sizes. A **workspace agent scope** covers every channel in one Slack workspace. A **channel agent scope** covers exactly one channel.

These three levels form a resolution chain. When `@Claude` is mentioned, configuration is resolved through the channel agent scope if one exists, then the workspace agent scope if one exists, and finally the org-level agent, which always exists. The most specific scope is consulted first, and anything that it leaves unset falls back toward the org-level agent.

Only the last link of the chain is guaranteed. A mention in a channel that has no channel agent scope starts from the workspace agent scope, if that workspace has one. Where neither kind of scope exists, the mention lands on the organization's single org-level agent.